Halfway through a long tabletop adventure, a player of an AI game-master app asks for shorter scene descriptions. The developer's code adds "Keep scenes under three sentences" to the top-level system prompt, and the long campaign history has to be processed afresh on the next call.

With prompt caching on the Claude Messages API, a change to the system prompt invalidates both the system cache and the message cache that follows it. A mid-conversation system message avoids that on models that support it. It is an entry with the role `system` appended to `messages`, and its text carries the new instruction:

```python
messages.append({
    "role": "system",
    "content": "Keep scenes under three sentences.",
})
```

In this Python snippet the original system prompt stays untouched, so the cached prefix (the part of the prompt already stored for reuse) still matches. The technique is unavailable on Claude Sonnet 5.